**Exposing a family of resources with one URI pattern (MCP)**

Suppose a Model Context Protocol (MCP) server wants clients to reach files in a project directory through a single pattern. It can describe them with `file:///{path}`, where the part in braces is a parameter that is filled in to construct a resource URI. The pattern syntax comes from RFC 6570 URI templates, and values for the parameter may be auto-completed through MCP's completion API. In version 2026-07-28 of the MCP specification, this mechanism for parameterized resources is called a resource template.